**Q: Claude Science only does animations for custom visuals, right? I need a network diagram I can poke at.**

No, animations are one option among several. In Claude, a Claude Science user can also ask for an interactive chart, a network, a 3D view, or a map. For your case, request an interactive network of your data, then select the result in Claude's answer to explore it beside the chat. These interactive viewers work on a computer once you have added Claude Science.

Keep in mind that each of these files carries the data it displays. Look over what's inside before you share the chat or share that single result.